Quitting too soon is a risk when Go code follows a Claude Managed Agents session, because two events resemble endings without being reasons to leave. In one, an error is reported but work can remain open. In the other, the session has gone idle only because it needs something from the client. With the Anthropic Go SDK's beta namespace, the first arrives as `anthropic.BetaManagedAgentsSessionErrorEvent`. The second is `anthropic.BetaManagedAgentsSessionStatusIdleEvent` when `StopReason.Type` reads `"requires_action"`.

```go
switch e := stream.Current().AsAny().(type) {
case anthropic.BetaManagedAgentsSessionErrorEvent:
    fmt.Println(e.Error.Message) // stay in the loop
case anthropic.BetaManagedAgentsSessionStatusIdleEvent:
    if e.StopReason.Type == "requires_action" {
        fmt.Println("waiting on the client") // stay in the loop
    }
}
```